**Planning checklist: a first coding agent with Claude Opus 4.7**

A small team with an Amazon Bedrock account wants to prototype a coding agent. These checks come before the first request.

**Do we need special approval to use Claude on Bedrock?** Claude in Amazon Bedrock has been open to all Bedrock customers since April 16, 2026. Claude Opus 4.7 and Claude Haiku 4.5 were made self-serve in the Bedrock console on that date. The Messages API path is `/anthropic/v1/messages`, and the opening spanned 27 AWS regions, with a choice of global or regional endpoints.

**What will help us write the integration?** Claude Code ships with the Claude API skill, an open-source Agent Skill released on April 29, 2026. It gives Claude current reference material for the Messages API and Claude Managed Agents in eight languages. The team can read it in the `skills/claude-api` folder of the anthropics/skills repository on GitHub.

**How can the agent pace itself?** Task budgets launched in beta on Claude Opus 4.7 and require the `task-budgets-2026-03-13` beta header. A task budget is an advisory number of tokens covering a whole agentic loop, which means thinking, tool calls, tool results and output. As tokens are spent, Claude Opus 4.7 watches a countdown, prioritizes the remaining work and brings the task to a graceful end. Confirm that the feature is offered on your chosen platform before designing around it.

**Which effort level suits long runs?** On Claude Opus 4.7, `xhigh` is tuned for coding and agentic tasks over 30 minutes. It sits between `high` and `max` and needs no beta header.